**Exclusion criteria in discover-brand triage**

The discover-brand skill in Tribe AI's Brand Voice plugin for Claude Cowork excludes three kinds of result during triage. Sources whose ranked score (the weighted factor score multiplied by the category trust weight) is below 0.1 are dropped. Clearly irrelevant results are dropped too, for example when "brand" is used in a product name and does not refer to brand guidelines. Duplicate content that has already been captured from another platform is the third kind left out.